**Telling which part of a Claude Tag Bundle was edited**

When someone edits a Claude Tag Bundle, the Activity Feed reports which part changed. Edited instructions are flagged as `system_prompt_addendum`, though the feed won't show their wording. A repository change is flagged as `github_installation_permissions`, and a plugin change as `plugin_ids`. Look for these names in `updated_fields` of the event `ccr_agent_proxy_profile_updated`, where "proxy profile" means Bundle. The Claude Tag API is in beta and limited to Claude Enterprise, and the feed captures changes only with the organization's Compliance API turned on.